Amara evaluates agents for a publishing house. She wants to see how the saved editing agent performs with its standing instructions removed and a different model underneath, without touching the version that editors use.

An `agent_with_overrides` object in `POST /v1/sessions` (Managed Agents, Claude API beta) covers both changes. Its `system` field has three behaviors: a string of up to 400,000 bytes of UTF-8 text replaces the system prompt, null clears it, and leaving the field out preserves it. The limit counts bytes, not characters. The `model` field takes a model string such as `claude-opus-5-5` or a `model_config` object, and omitting it uses the agent's model.

```json
{
  "agent": {
    "type": "agent_with_overrides",
    "id": "AGENT_ID",
    "model": "claude-opus-5-5",
    "system": null
  },
  "environment_id": "ENVIRONMENT_ID"
}
```

For a later trial with the house style guide as instructions, she puts that text in `system`.